A market-analysis agent sometimes stops partway through a turn with `stop_reason: "pause_turn"`. The developer's workaround is to send a user message saying "keep going", and the Claude API rejects it.

The agent runs on message threads (beta), which hold the conversation on the server between requests. While a turn is paused, a new `user` message is not accepted. The way to resume is a continue request from the paused response's `id` with an empty message list. In Python, with `paused` as that response:

```python
resumed = client.beta.messages.create(
    model="claude-opus-5-6",
    max_tokens=1024,
    messages=[],
    thread={"type": "continue", "previous_message_id": paused.id},
    betas=["message-threads-2026-08-12"],
)
```

Any other fixed fields from the create request are repeated as usual. Should this request return a 404 error, the agent replays the full conversation, paused response included, in a new request with `thread={"type": "create"}`. Requests that enable Resumable Messages (beta) follow other steps.